A refusal fallback names another model to try when the Claude API refuses a request, and the feature is opt-in. Nothing is retried unless the developer has turned fallbacks on, and a refused request with none configured simply stops. In the Anthropic PHP SDK, opting in means either passing the server-side `fallbacks` parameter on the beta messages call or, for providers without server-side support, adding `RefusalFallbackMiddleware` to the client. `MantleClient` and `Foundry\Client` need a hand-written retry instead.